**Scope of Anthropic's data deletion guidance for Team and Enterprise plans**

The Anthropic Privacy Center guidance on deleting data sent via Claude Team and Enterprise plans applies to Anthropic's commercial products. Claude for Work and the Anthropic API are examples of these products. Consumer products, such as Claude Free, Pro, Max and Ultra, fall outside this guidance and are addressed separately, as is Claude Code when used by accounts on those consumer plans.